Teams that sell to technical buyers and want go-to-market (GTM) intelligence, prospecting and buying signals inside Claude can find a connector for that purpose on the Claude marketplace. It comes from Onfire, which describes itself as an AI revenue-intelligence platform for technical-buyer GTM, and those three areas make up the listing's one-line summary.